**Q: A colleague told me the docx tutorial in Anthropic's Resume Generator demo only allows Arial. Is it really that strict?**

It is not. The docx-js.md tutorial in the demo's docx skill lists three professional font combinations, and all-Arial is just one of them:

- **Arial for headers and Arial for body.** The tutorial calls this the most universally supported choice, clean and professional.
- **Times New Roman for headers and Arial for body.** This pairs classic serif headers with a modern sans-serif body.
- **Georgia for headers and Verdana for body.** The tutorial describes this as optimized for screen reading, with elegant contrast.

Arial is the font that the tutorial's own style example sets as the document default with the `docx` JavaScript library, but the third combination does not use it at all.